`checkout` is an optional field on a `github_repository` resource, the entry that mounts a GitHub repository into the sessions of a Managed Agents deployment (beta Claude API, `POST /v1/deployments`). It selects what gets checked out and takes one of two shapes: a branch object with a `name`, or a commit object with a `sha`. The `sha` is a full commit SHA in hexadecimal characters, between 7 and 64 characters long. Leaving `checkout` out selects the repository's default branch.

```json
"checkout": {"type": "branch", "name": "develop"}
```

```json
"checkout": {"type": "commit", "sha": "9fceb02d0ae598e95dc970b74767f19372d61af8"}
```